The cache of server-managed settings in Claude Code has a limited life: administrators should plan for it to expire 24 hours after the last successful fetch from Anthropic's servers. If a startup fetch fails while the cache is still within that period, Claude Code warns, in interactive sessions and in Claude Desktop's Code tab, that the cached policy is in effect.